**Q: Whenever a setting changes in a long chat, I just rewrite my `system` parameter. I figured the conversation history stays cached since I didn't touch it. Is that so?**

No, the history loses its cache too. Prompt caching in the Claude API is a prefix match, and the prompt renders in the order `tools`, `system`, `messages`. An edit to top-level `system` lands ahead of the whole conversation, so every cached turn gets re-processed uncached.

Send the change as a mid-conversation system message instead: `{"role": "system", "content": "..."}` appended to `messages[]`. Because it comes after the history, the cached prefix stays intact. It needs no beta header on supporting models such as Claude Opus 5.5; Claude Sonnet 5 lacks it.